Why does an operator of a Claude Enterprise MCP tunnel write down a date when a new credential arrives? The tunnel client in the tunnel stack loads that credential at startup and drops its connection soon after the credential has expired. The recorded date tells the operator when that disconnection is coming. The credential is called the connect token, and noting its expiry is the operator's first task after receiving it, ahead of moving the installs.